**Cost goal or latency goal: what changes in an eval hill-climb on a Claude app**

An eval hill-climb improves a Claude-powered app by making one change per round and rerunning a fixed eval. The number being moved is often cost or latency rather than the quality score, and a prompt edit is handled differently under each of those goals.

| Question | Goal: lower cost | Goal: lower latency |
|---|---|---|
| What precedes a prompt-text round? | Pricing the instruction | A latency search that fixes model and effort |
| What is computed by hand? | Input tokens per request × requests per case | The chosen percentile, from `results.jsonl` |
| What is the trap? | Spending a round on text that costs more than it saves | Comparing configurations on the report's mean |

**Under a cost goal,** new prompt text is itself an expense. Set its price against the saving you predict, and some candidates fail on paper before a round is spent.

**Under a latency goal,** single-change rounds cannot evaluate combinations. The latency search measures model, effort and thinking together, then layers the other changes in combination onto the best result. The loop contributes its saved state, and it takes over prompt-text changes after model and effort are settled.

The acceptance test for quality also shifts. The bar set for the latency optimization takes precedence over the loop's "within noise of baseline", and they amount to the same thing only when no bar was stated. That optimization's set-aside tasks and final re-run apply as well. Because the report's latency column averages the tasks, a percentile comparison is worked out from the individual rows.